**Reading a Managed Agents session's events without handling pages**

A Go program that polls a Claude Managed Agents session for events doesn't have to request each page of results itself. The SDK offers an iterator that paginates automatically: the program loops while `Next()` is true, takes each event from `Current()`, and inspects `Err()` afterwards. That iterator comes from the beta method `client.Beta.Sessions.Events.ListAutoPaging`. This example collects every event's type by ID.

```go
iter := client.Beta.Sessions.Events.ListAutoPaging(ctx, session.ID, anthropic.BetaSessionEventListParams{})
types := map[string]any{}
for iter.Next() {
    types[iter.Current().ID] = iter.Current().Type
}
if err := iter.Err(); err != nil {
    panic(err)
}
fmt.Println(types)
```